**What kinds of numbers come back from `/v1/organizations/usage_report/claude_code`? Sketching dashboard panels.**

The Claude Code Analytics API, which serves that endpoint, reports three families of daily metrics.

Productivity metrics cover sessions, lines of code added, lines of code removed, commits and pull requests created with Claude Code. Tool metrics give acceptance and rejection rates for four Claude Code tools: Edit, MultiEdit, Write and NotebookEdit. Token and cost data is broken down by Claude model.

Label the cost panel with care, since those costs are estimates. Everything is aggregated for the single day named in `starting_at`, and Admin API credentials are required to fetch it.